# Troubleshooting: results from Claude are not what you expected

Each entry below pairs a symptom with the Claude Cookbook recipe that addresses it.

## My agentic search scores don't match the published numbers

*Applies to:* harnesses built on the Messages API.

Compare your harness with "Reproduce Claude's agentic search benchmark scores in the Messages API" (June 2026). That recipe builds a harness that reproduces the published scores on two benchmarks, DeepSearchQA and BrowseComp. It relies on three features:

- programmatic tool calling, in which Claude writes code that calls tools in the code execution environment
- server-side compaction
- task budgets

Check which of the three your harness uses.

## Quality fell after I shipped a new prompt

*Applies to:* Claude Managed Agents.

Prompt versions are kept on the server, so rolling back means pinning sessions to the earlier version. "Managed Agents tutorial: prompt versioning and rollback" (April 2026) rehearses this failure. Version 1 is created and evaluated on a labelled test set, version 2 ships, a regression is detected, and sessions are pinned to version 1. The tutorial covers `agents.update`, version pinning on `sessions.create`, and the question of where the review gate moves when prompts are not code.

## A request to Claude Fable 5 was blocked

*Applies to:* Claude Fable 5.

When a safety classifier blocks a Fable 5 request, an application can detect the block and fall back to Opus 4.8. "Classifier fallback and billing for Claude Fable 5" (June 2026) demonstrates both a server-side fallback and an SDK-based fallback on the client. Read its treatment of streaming behavior if you stream responses. It also described the billing changes that were new when it was published.